Communities of Practice are open forums that Syracuse University created so that any faculty or staff member can come and talk about cheating, mental health, sustainability or whatever else concerns them about AI. Jeff Rubin, the university's Senior Vice President and Chief Digital Officer, described them in Anthropic's customer Q&A on Syracuse's Claude rollout. He said they include psychologists, education researchers and technologists, whose charge is to help create guidance and inform the community.